For a university software course, a teaching assistant is designing a project in which students build a bot that lets Claude repair broken source files. Some students hold Amazon accounts, others use Google or Microsoft clouds, and she worries that part of the class will be locked out.

The project can rest on the text editor tool, Anthropic's predefined tool for viewing, creating and editing files. It is available through the Messages API on seven platforms:

- Claude API
- Claude Platform on AWS
- Amazon Bedrock
- Amazon Bedrock (bedrock-runtime)
- Microsoft Foundry
- Claude Models on Google Cloud (Anthropic managed)
- Claude Models on Google Cloud (Google managed)

The tool has stable status on all seven and works with all models. Because it is client-side, each student writes the code that executes `view`, `str_replace`, `create` and `insert` in their own environment.